A backend developer hosts her company's configuration server on one domain and its model gateway on another. The server's response includes the gateway address, yet Claude's desktop app acts as if it never received one.

In Claude Desktop on 3P, the third-party deployment, the key `inferenceGatewayBaseUrl`, which holds the full URL of the inference gateway endpoint, is origin-pinned. A URL delivered by a bootstrap server must share the origin of `bootstrapUrl`, or Claude Desktop drops it. Her two domains are different origins, so the value is discarded.

She has three ways forward. She can serve the gateway from the same origin as `bootstrapUrl`. She can set `bootstrapOidc`, which lifts the limit. Or she can deliver the gateway URL through an MDM profile, the local configuration file or the Enterprise Admin Console, since the limit does not apply to values set there.